A Python program that wants schema-shaped data from a Claude Agent SDK agent after its tool calls should trust a streamed message only when three things hold: it is the result message, it reports no error, and it contains structured data.

```python
isinstance(message, ResultMessage) and not message.is_error and message.structured_output
```

Those messages are produced by an `async for` loop over `query()`. The names `query`, `ClaudeAgentOptions` and `ResultMessage` are all imported from `claude_agent_sdk`. The request for structured data is made by passing a JSON Schema dict, called `todo_schema` here, through the `output_format` option in the `options` argument:

```python
options=ClaudeAgentOptions(
    output_format={"type": "json_schema", "schema": todo_schema}
)
```